**Turning a test case into a model response**

For an evaluation to grade anything, each test case's inputs must be placed into the prompt and the model's response handed back. In Claude Academy's "Claude with Amazon Bedrock" course, that takes an f-string filled with values like `prompt_inputs["height"]`, an empty `messages` list, a call to `add_user_message` and a call to `chat`. The Python function holding these steps is `run_prompt`:

```python
def run_prompt(prompt_inputs):
    prompt = f"""
    What should this person eat?
    
    - Height: {prompt_inputs["height"]}
    - Weight: {prompt_inputs["weight"]}
    - Goal: {prompt_inputs["goal"]}
    - Dietary restrictions: {prompt_inputs["restrictions"]}
    """
    
    messages = []
    add_user_message(messages, prompt)
    return chat(messages)
```